A skill that succeeds only on its handful of test examples is useless, because the aim is a skill that serves a great many different prompts. The small example set exists for speed: the user is familiar with it and can assess results fast. When a problem keeps coming back, narrow overfitted patches and oppressively constrictive MUSTs are discouraged. Trying another metaphor or recommending another pattern of working is relatively cheap and may turn up something great. Anthropic's skill-creator skill, in the claude-plugins-official repository, gives Claude this advice under the heading "Generalize from the feedback."